Deep into a long migration session, Yuki realizes she can't remember which model she is using, and she has no sense of how full the conversation's context has become. She would like both visible at a glance.

Claude Code's `statusLine` setting shows a status line below the prompt. Yuki adds this to `~/.claude/settings.json`, her personal file for every project:

```json
{
  "statusLine": {
    "type": "command",
    "command": "jq -r '\"[\\(.model.display_name)] \\(.context_window.used_percentage // 0)% context\"'",
    "padding": 2
  }
}
```

The `type` is `"command"`, and the `command` here is a `jq` call. It puts `.model.display_name` in square brackets and follows it with `.context_window.used_percentage`, so the line shows the model name and the percentage of context used. The backslashes escape the quotes and backslashes inside the JSON string, so she copies them exactly as written.